**Scan passed, version served, zero members have the plugin. What setting am I missing?** *Created it by API yesterday in our Claude Enterprise org.*

Look at the installation setting, which controls who can use an organization-owned plugin. The Plugins API treats serving and availability separately: choosing a served version does not make the plugin available to anyone. A plugin created through the API inherits its marketplace's default setting, and that default is `not_available` unless someone has set one.

The plugin object shows this in `organization_installation_preference`, while `organization_installation_preference_inherited` says whether the value comes from the marketplace default. To give members access, set a value for the whole organization or for one group with `POST /v1/organizations/plugins/{plugin_id}/installation_settings/{target}`, using an Enterprise Admin API key that has `write:plugins`.